Three questions came back when a developer at a solar-panel installer proposed using Claude to draft customer quotes. How do requests prove who sent them? Where are permissions managed? Where does the bill show up? The company does all three through AWS today and would like to continue.

Claude Platform on AWS answers each with an AWS mechanism. It is Anthropic-operated access to the Claude Developer Platform through AWS infrastructure:

- **Authentication:** requests use SigV4, meaning they are signed with AWS credentials, under the service name `aws-external-anthropic`.
- **Access control:** AWS IAM decides who may call Claude.
- **Billing:** usage is billed through AWS Marketplace.

Requests go to `https://aws-external-anthropic.{region}.api.aws/v1/...`. The quoting tool's client needs an AWS region and a Claude workspace ID, given as constructor arguments or through `AWS_REGION` and `ANTHROPIC_AWS_WORKSPACE_ID`; neither has a default. This service is separate from Amazon Bedrock, which AWS runs.